A freelance book illustrator spends part of every afternoon on chores inside her design app and would rather spend that time drawing. She wonders whether Claude can reach into the app and take over some of the routine work.

If her app is Affinity, the Claude marketplace has a listing for it. The listing's pitch reads: "Spend more time on your craft by automating repetitive tasks with Claude and Affinity". It is built on the Affinity MCP server, the piece of software that links Claude to the Affinity by Canva desktop app.

The listing carries an "Add to Claude" button. The server itself runs on her own device and is switched on from Settings inside Affinity by Canva. It is active only while Claude desktop and Affinity are both running.